**Matching containers to the chats that own them**

To trace which test chat belongs to which running container, a developer of a comic-script formatter has been asking each agent for its hostname and noting the answers on paper. He runs self-hosted Claude Managed Agents in the Docker Compose development stack, where the mapping is already recorded.

Every sandbox container, the place where a session's tools run, has a `cma-server.session` label whose value is the ID of its session. One command in the terminal kept for Compose prints them all:

```bash
docker ps --filter label=cma-server.sandbox --format '{{.Label "cma-server.session"}}'
```

The output covers only sessions that have a container. A session still waiting for a worker has none yet, so its ID won't appear. That makes the list useful when all 10 workers are busy: it names the sessions holding them, which are the candidates for archiving.